**Putting a spend limit in place with the Anthropic Go SDK**

To put a spend limit on an organization from Go, do not look for `SpendLimits.New` or `SpendLimits.Update`, because the Anthropic Go SDK's beta `SpendLimits` service offers only `Get`, `List`, `Delete` and `Set`. The write goes to POST /v1/organizations/spend_limits, and the response comes back as a `*anthropic.BetaSpendLimit` plus an `error`. Build an `anthropic.BetaOrganizationSpendLimitSetParams` and pass it to `client.Beta.Organization.SpendLimits.Set`.

```go
// params is a populated anthropic.BetaOrganizationSpendLimitSetParams
spendLimit, err := client.Beta.Organization.SpendLimits.Set(ctx, params)
if err != nil {
	return err
}
```